Bito released its AI-powered developer agents in 2023. Amar Goel, the company's CEO and Co-Founder, described the aim behind the launch in Anthropic's case study on Bito: "our main objective was to seamlessly integrate AI into software developers' everyday workflows, increasing productivity and efficiency in writing excellent, clean code."